A consultant reviewing example code for a client notices that the prompts under test are written as code in one particular language, even though the testing tool accepts many formats. She wants to know why the authors chose it.

The example is the classification evaluation in Anthropic's claude-cookbooks repository, which runs on Promptfoo. Promptfoo can import prompts in many different formats, and one option is a prompt function, meaning a function that returns the prompt. The cookbook writes these functions in Python, in `prompts.py`.

Python was chosen for reuse. It lets the evaluation reuse the VectorDB class, defined in `vectordb.py`, and that class is necessary for RAG (retrieval-augmented generation). To understand the retrieval side of the evaluation, the consultant should read `vectordb.py` alongside `prompts.py`.